**My project imported into Claude Desktop on 3P, but the knowledge files and chat attachments are missing. Did something break?**

Nothing broke. The import from Claude Enterprise into Claude Desktop on 3P (Claude Desktop on a third-party provider) doesn't bring over project knowledge files or chat attachments, because a user's export never includes file contents. Chats keep the messages that mention a file, but not the file itself. Gather the originals and add them back to the project in Claude Desktop.

The only export that includes file contents is the Primary Owner's organization export. Even that one leaves out Word, Excel, PowerPoint, and PDF files that Claude created. Your organization should keep it as an archive.